**We have a BAA with Anthropic. Can PHI go through the workspace where we turned on 30-day retention?**

That depends on what the agreement says. If your Business Associate Agreement (BAA) covers protected health information (PHI) only when you use zero data retention (ZDR), keep PHI out of any Claude workspace with 30-day retention, including the one you set up for end customers who aren't eligible for ZDR. When you need to use PHI with a model that requires 30-day retention, ask your Anthropic account team about a separate HIPAA-ready organization. Send no PHI there until the account team confirms that the organization is ready.